**If one of my listeners throws, does the whole email sync go down with it?**

It doesn't. In the Claude Agent SDK email-agent demo, `ListenersManager.checkEvent()` is the TypeScript method that runs listeners for an event, and it wraps each handler call in try-catch:

```typescript
try {
  console.log(`Executing listener: ${id}`);
  const context = this.createContext(listener.config);
  await listener.handler(data, context);
} catch (error) {
  console.error(`Listener ${id} failed:`, error);
  // Continue with other listeners, don't fail entire sync
}
```

An exception from one handler is logged together with that listener's ID. The remaining listeners still run, and the email sync as a whole does not fail. To find a broken listener, look for the `failed:` line in the console output.